**Letting Claude search documents but not email**

You might want Claude to find your Microsoft documents while staying out of your mailbox. That doesn't require disconnecting your Microsoft account, because each tool in the Microsoft 365 connector can be switched separately. Click "Microsoft 365" in Claude, leave document search enabled, and toggle email access off in the area labeled Tool permissions. The same toggles turn a tool back on when you want it again.